An in-house lawyer built a table of the elements of a contract claim when the suit was filed. Months later, depositions are starting, and she wonders whether she has to rebuild the whole thing for the new stage.

She does not, if she uses the `/claim-chart` skill in the Litigation Counsel plugin of Anthropic's claude-for-legal repository. Its civil mode builds an element chart, which lists what must be proved and the evidence for each item. Step 5 of that workflow tells Claude to ask which phase the case is in: pre-filing/pleadings, discovery, motion for summary judgment (MSJ), or trial. The instruction is "Same chart; different framing on the output." The rows and evidence stay put. The phase decides which question the output answers, from plausibility of the pleading at the start to order of proof at trial.